Back from a trade show, an event sponsorship coordinator named Kwame has a scrappy list. For one person he has a LinkedIn profile link, for another an email address, and for a third only a job title and a company. He wants a way to reach each of them.

The `/apollo:enrich-lead` skill in the Apollo plugin for Claude Code and Cowork accepts a name, company, LinkedIn URL or email. It returns a complete contact card with email, phone, title, location, company details and suggested next actions. The title-and-company case also works, because the skill handles fuzzy lookups such as "CEO of Figma", and it falls back to search when an exact match fails. People enrichment costs 1 Apollo credit per person, and the plugin's README says the plugin always warns before consuming credits.